Hand-written WHERE clauses that recreate a canonical population filter are, according to Anthropic, the dominant wrong-answer mode for its warehouse queries. The remedy is to have Claude look for the named version of each such filter, called a segment, every time it runs keyword discovery in the governed semantic layer. Anthropic records this as a bolded rule in the Discover step of its warehouse skill skeleton, published in the appendix of "How Anthropic enables self-service data analytics with Claude" on June 3, 2026.